Picture a Go chat assistant that gives Claude a weather lookup tool and streams its answers. Its developer would like messages assembled and tool calls executed without writing that logic by hand. The Claude API Go SDK covers this case with a beta feature that does both automatically: the streaming tool runner, obtained from `client.Beta.Messages.NewToolRunnerStreaming`. Here `tools` has type `[]anthropic.BetaTool`, and `params` has type `BetaMessageNewParams`.

```go
runner := client.Beta.Messages.NewToolRunnerStreaming(
    tools,
    anthropic.BetaToolRunnerParams{
        BetaMessageNewParams: params,
        MaxIterations:        5,
    },
)
```